**I assume Claude only uses the TRES rollup skill if I say the word "rollup". Correct?**

No, the triggers are wider than that. The tres-rollup-rules skill in the TRES Finance plugin for Claude Code is written to activate on requests about aggregating or consolidating transactions, reducing transaction noise, or rolling up gas fees, staking rewards or micro-transactions. Its listed trigger phrases include "suggest rollup rules" and "daily rollup", but also ones without the term, such as "too many transactions", "aggregate transactions" and "reduce transaction count". The skill also instructs Claude to raise the idea unprompted: when a wallet has too many transactions, high-frequency activity or noisy ledger entries, Claude is told to suggest rollup rules, which collapse repetitive sub-transactions into one entry per day or month.